**`UserPromptExpansion` input fields (Claude Code)**

A `UserPromptExpansion` hook in Claude Code, which runs when a user-typed command expands into a prompt, receives JSON input with five fields beyond the common input fields: `expansion_type`, `command_name`, `command_args`, `command_source`, and the `prompt` string. The `expansion_type` field holds `slash_command` for skill and custom commands, or `mcp_prompt` for prompts that come from an MCP server.